Claude Fable 5.2's prefix check looks at each Messages API request for mid-conversation changes to `system`, `tools` or earlier messages. When one of these has changed and thinking blocks (the model's earlier reasoning) are sent back, the check fails and the request gets a 400 error. Test code coming from Claude Opus 5.5 before switching. Code that passes the prefix check on Claude Opus 5.6 doesn't need testing again, as Claude Fable 5.2 checks for the same edits.